A housing clinic supervisor shared only four documents during setup and wonders what one upload would help most. In Anthropic's claude-for-legal legal-clinic plugin, a practice profile written from fewer than 10 materials gets a LIMITED DATA flag. When that flag is set, the cold-start-interview skill tells Claude to say plainly that the profile is thin and that the other skills will be generic until more materials arrive. Claude is also told to be specific on two points. It names the biggest gap, for instance that a missing handbook leaves `/ramp` onboarding covering commands only. It names the biggest easy win too, such as uploading two or three motions the clinic recently filed so that `/draft` gets much sharper on the clinic's formatting conventions.